**Worked example: mocking an MCP server for a plugin eval suite**

Suppose a Claude Code plugin calls an MCP server named `tracker`, and its author wants every case in `claude plugin eval` (v2.1.269 or later) to get mocked answers from it. Suite-wide mocks are optional and go in `evals/mocks/<server>/`:

```text
evals/mocks/
└── tracker/
    ├── list_issues.md
    ├── _server.md
    ├── _tools.json
    └── fixtures/
        └── issues.json
```

`list_issues.md` mocks one tool, and its body is the tool result. The author keeps the data in `fixtures/` and inserts it with this body:

```text
{{file:fixtures/issues.json}}
```

The two files that start with an underscore are optional. `_server.md` defines one agent that answers several of the server's tools. `_tools.json` is a saved `tools/list` response, which supplies the real tool descriptions and schemas.

After the suite runs, a new directory appears under the eval directory:

```text
evals/results/<timestamp>/
├── aggregate-result.json
├── report.html
└── mock-recordings/
```

The first two files are the scored results as JSON and as an HTML report. `mock-recordings/` collects the answers that agent mocks gave in clean runs, together with an `ADOPT.txt` file. Once adopted, this server's recordings live in `evals/mocks/.replay/tracker/`, following the pattern `evals/mocks/.replay/<server>/`, and they are answered without a model call.

Each run writes another timestamped directory, and the author adds `results/` to `.gitignore`. The adopted recordings sit under `mocks/`, outside that ignored directory.